# Design note: session estimate or your own budget data in the Claude Desktop on 3P status line

The status line in Claude Desktop on third-party (3P) shows the first non-empty line printed by the program set in `sessionStatusLine`. A spending line can draw on two kinds of data.

**The session estimate.** The program's JSON input can include `cost.total_cost_usd`, a US dollar number with at most six decimal places and no exponent. It covers one session so far and is summed by Claude Desktop on the user's device, for sessions in the Claude and Code tabs, Code sessions over SSH included. Claude Desktop sends it only if `inferenceModelPricingEnabled` is on and an estimate exists. It is meant for display and may not equal the provider's bill. An organization that wants only this number can leave the status line unset, because the built-in "Session cost (estimate)" line shows that same sum. On version 4.16336.0 or later with `inferenceModelPricingEnabled` on, a status line replaces the built-in line.

**Data you supply.** The macOS and Linux sample program takes its numbers from `/opt/example/budget.txt`, which your own scheduled job keeps current. The file holds dollars used and the limit as two whole numbers, so `410 500` produces `■■■■■■■■□□ 82% of $500 used this month`. The bar is red (ANSI code 31) from 90%, yellow (33) from 70%, and green (32) below that. Any other file contents produce no output and therefore no line.

**Freshness.** Neither design refreshes on a clock. Claude Desktop runs the program at five moments: a session opening, Claude finishing a turn, a turn's result arriving, a change of model by the user, and the app regaining focus. An update to the budget file becomes visible at the next of these.